Candidates rehearse with a mock job-interview app, and its developer must decide the exact moment an answer joins the saved transcript: when the candidate presses send, or later.

Later is correct. The app uses message threads (Messages API beta `message-threads-2026-08-12`, model `claude-opus-5-6`) and sends `thread` from its own Python code, so its transcript is what gets replayed whenever the server can't continue the thread. That copy should change only after a successful reply whose `stop_reason` is not `"refusal"`:

```python
history.extend(new_messages)
history.append({"role": "assistant", "content": reply.content})
previous_id = reply.id
```

The three lines add the candidate's messages, add Claude's reply as an assistant message, and save `reply.id` as the `previous_message_id` for the next continue request. Until then, full-conversation requests use `history + new_messages`, which leaves `history` alone. A failed turn therefore leaves the transcript untouched.